# Decision guide: terminals, hosts and the lockfile in the OpenShell demo

The NVIDIA OpenShell demo in anthropics/claude-quickstarts serves Claude Managed Agents sessions from a self-hosted environment, a queue polled by `./start.sh`. These choices come up as usage grows.

**One session at a time is enough.** Run a single `./start.sh`. A poller serves one session at a time. Each time a session has something to run it gets a work item in the queue, and the `ant` CLI stops that item the moment the `--on-work` script returns. The demo's `on-work.sh` therefore waits for the worker to exit.

**Several sessions must run concurrently.** Open as many terminals as you want sessions and run `./start.sh` in each. The queue spreads sessions among them.

**You are considering more hosts.** This works, with a caveat. A sandbox lives on one host's gateway, the local OpenShell service that creates sandboxes. If a different host claims a follow-up message, it begins with an empty `/workspace`.

**Sessions will be started from another machine.** That machine needs the same `claude-lock.json`, where `ant apply` recorded the IDs of the agent (from `agents/openshell-demo.md`) and the environment (from `environments/self-hosted.yaml`). IDs are keyed by the declaring file:

```sh
agent=$(jq -r '.resources["./agents/openshell-demo.md"].id' claude-lock.json)
```

Pass the IDs to `ant beta:sessions create` through `--agent` and `--environment-id`, along with an `--initial-event`. The agent's messages come back from `ant beta:sessions:events list` with `--type agent.message`.

**The agent needs changing.** Edit its file and rerun `ant apply`; thanks to the lockfile, you get a new version of the same agent. Commit the lockfile in your own project, even though the quickstarts repository ignores it.